**Q: I'm a C# developer and have never wrapped a C++ library. Does the Zoom plugin's Windows Video SDK material explain how to call native code from .NET?**

It links to a guide on that. The video-sdk/windows skill in the partner-built Zoom plugin (`anthropics/knowledge-work-plugins`) points to 8 C++/CLI wrapper patterns for native-to-.NET interop in `examples/dotnet-winforms/README.md`, and presents them as applying to any native library:

1. Basic wrapper structure: project setup and class layout
2. Opaque `void*` pointers to hide native types
3. `gcroot` callbacks for native-to-managed events
4. Destructor and finalizer (`IDisposable`) for cleanup
5. String conversion between `String^` and `wstring`/`string`
6. Array and buffer conversion with `pin_ptr` and `Marshal::Copy`
7. Thread marshaling to the UI thread
8. LockBits for fast image conversion

A list of common wrapper errors is linked as well.